**Where `memory_versions` sits in the URL**

`memory_versions` is a direct child of the memory store in Claude Managed Agents (beta) paths, and no individual memory appears in between.

```
GET /v1/memory_stores/{memory_store_id}/memory_versions
GET /v1/memory_stores/{memory_store_id}/memory_versions/{version_id}
```

The first line is ListMemoryVersions, which lists the store's immutable per-mutation snapshots. The second is GetMemoryVersion, which returns the fields seen in the list together with that version's full `content`. Being memory store endpoints, they use the `agent-memory-2026-07-22` beta header.